A Linux administrator tests the team's Git host ahead of the Claude Desktop older-servers change, and the connection ends with `no matching key exchange method found`. He ran:

```bash
ssh -o "KexAlgorithms=-diffie-hellman-*,mlkem*,sntrup*" -o "HostKeyAlgorithms=-ssh-dss*,ssh-rsa*" -p 22 git.example.com
```

This result means the server needs a change. In chats and tasks, commands that Claude runs, such as `git` and `ssh`, will stop connecting to servers that support only older encryption methods, such as finite field Diffie-Hellman key exchange. The fix is to add `ecdh-sha2-nistp521` alongside the server's current key exchange methods, rather than in place of them. He then runs the command again and follows whichever result matches first. The steps apply to Claude for Government and Claude Desktop on third-party (3P), and servers should be ready by January 4, 2027.